**Missing `app.connect()` and zero-height iframes: the usual causes of an invisible MCP App**

A missing `app.connect()` call and an iframe with zero height are the two usual reasons that an MCP App can't be seen in Claude. An MCP App is an app that Claude loads in an iframe with a Model Context Protocol (MCP) tool call. Either fault produces the same symptom: the tool call is visible in the conversation and the app beneath it is not. No other issue comes up as often during MCP App development.